**Q:** Does `RunToCompletion` in Go give me a string, or every message from the conversation? I only care about Claude's last answer.

**A:** Neither: it returns one message, the final one, plus an error. On the Anthropic Go SDK's beta tool runner, the call drives the conversation loop until Claude produces a final response:

```go
message, err := runner.RunToCompletion(context.Background())
if err != nil {
    log.Fatal(err)
}
```

Here `runner` comes from `client.Beta.Messages.NewToolRunner`. The `message` value is a `*BetaMessage`, and its `Content` field is a `[]BetaContentBlockUnion`, a slice of content blocks. To get printable text, loop over the slice and narrow each block with `block.AsAny().(type)`, matching `anthropic.BetaTextBlock`. If you later want each message along the way, the runner's `All()` iterator provides them, and `NextMessage()` advances one step at a time.